**One `file_id` per document a Skill creates**

`file_id` is the reference that a Claude Messages API response gives for each file an Agent Skill produces. Skills write Excel, PowerPoint, PDF and Word documents during code execution, and every created file gets its own ID inside the code-execution tool result blocks. A request that yields a workbook and a slide deck therefore returns two IDs. The ID is a reference only: retrieving the actual content takes a separate download through the Files API.